The wage-hour-qa skill, in the employment-legal plugin of Anthropic's anthropics/claude-for-legal repository, lists exemption salary thresholds among the items that need a currency check, meaning confirmation that the figure is still in force. The check covers both federal and state thresholds. According to the skill, several states index their thresholds annually and several have tiers by employer size. For the question "Is this role exempt?", it directs Claude to research those thresholds, verifying current amounts and any tiers, along with the applicable duties test or tests.